# Evidence that a replacement connect token is live

Storing a new connect token for a Claude Enterprise MCP tunnel and running on it are separate events. After a leak, each install type offers its own proof.

**Helm, token stored by you.** The first signal comes from creating the Secret, when `kubectl` prints its timestamped name:

```bash
(
  printf 'Connect token: '; read -rs TOKEN; echo
  [ -n "$TOKEN" ] && printf %s "$TOKEN" |
    kubectl -n mcp-tunnel create secret generic "tunnel-connect-$(date +%Y%m%d%H%M)" \
      --from-file=connect-token=/dev/stdin
)
```

An empty token stops at the `-n` test. Once `tunnel.connectTokenSecret` names the new Secret and the change is applied, query the gateway pods, which get the token through `TUNNEL_TOKEN`:

```bash
kubectl -n mcp-tunnel get pods -l app.kubernetes.io/instance=mcp-tunnel,app.kubernetes.io/component=gateway \
  -o jsonpath='{..env[?(@.name=="TUNNEL_TOKEN")].valueFrom.secretKeyRef.name}'
```

A second name in the output means that you can't yet go on to delete the old Secret. Substitute your install name for `mcp-tunnel` if it differs.

**Helm, token written by a secrets tool.** The Secret is kept, so check its content: confirm that it holds the new token, and never let the leaked one be written back. Give `tunnel.tokenVersion` any new value and apply it. The work is done when all old pods have gone and every new pod is Ready, which on Helm means connected to Anthropic.

**Docker Compose.** The log is the evidence. With the new token stored, run these in the deployment directory:

```bash
docker compose up -d --force-recreate --no-deps tunnel-client
docker compose logs tunnel-client
```

Success has two parts: `relay authenticated` is present, and `at capacity` is absent. Otherwise, trace the cause through the tunnel client errors.